**Getting the code cloned before a fix begins**

If you want the right code cloned before Claude Tag begins reproducing and fixing a bug reported in Slack, the wording of your message to `@Claude` takes care of it. A request that opens with `@Claude in acme/data-pipeline,` and then describes the fix gets that codebase cloned ahead of the work. The habit to keep when asking for a bug fix is to name the repository in the prompt.